"A strict tool call is missing or cut off", an entry in Troubleshooting structured outputs for the Claude API, describes only models later than Claude 5.5. Strict tools are those marked `strict: true`. One part of the entry is an exception: its advice to run tools only when the stop reason is `tool_use` also holds for Claude Mythos Preview and models numbered 5.5 or lower.